**Q: We're in a state with daily overtime, and I've got a crew whose shifts run past midnight. What does payroll-prep in Anthropic's Small Business plugin do with those two things?**

In both cases the owner's own rule comes first. For daily-overtime states, the skill's overtime rules say the owner's rule wins. If the owner has not stated one, the skill applies weekly overtime and says so explicitly. For a shift that crosses midnight, the hours belong to the day the shift started, unless the owner's policy differs. The plugin does not provide financial, tax, legal or HR advice, and its README says outputs should be reviewed by you and, where appropriate, a qualified professional before use.